`_template/README.md` is the template that every demo follows in the `demos` directory of anthropics/claude-code-playground, a GitHub repository maintained by the Anthropic DevRel team. The directory is organized as one folder per demo. Following the template, a demo includes the model that was used, the prompts, and what did not work. One condition applies to the first of these items: only publicly available models may be used.